**Choosing boundary values for a test suite**

Before shipping a wrapper library for Claude's web access rules, a developer at a trail map publisher wants tests at the exact edges: how many items, how long, and what failure comes back.

The wrapper calls the Claude Tag API, in beta for Claude Enterprise organizations only, to manage domain entries, the allow and block rules in a Bundle. An entry's `match` object holds lists that select requests. Three limits apply:

| What | Limit | Response when exceeded |
| --- | --- | --- |
| Each list in `match` | 1–100 items | `400`, no error code |
| Each path pattern | 1–1,024 bytes | `400`, no error code |
| Entries in a Bundle | 500 | `400` with `domain_limit_exceeded` |

Useful failing cases are an empty list, a list of 101 items, an empty pattern, and a pattern of 1,025 bytes. The pattern limit counts bytes, so the tests should measure length that way.